A platform engineer is choosing where to host a research chat app and worries that long answers will be cut off midway. For the Chat SDK × Claude Managed Agents quickstart (`managed-agents/chat-sdk` in the anthropics/claude-quickstarts repository), the binding constraint is duration rather than runtime: `/api/chat` stays open for the whole turn, and serverless caps are often seconds.

One route is `npm start` with `HOST=0.0.0.0`, a single long-lived process that holds streams as long as a turn needs. That `HOST` value should be set only after replacing the demo `getUser` in `src/bot.ts`, which trusts every caller. The other route uses the fact that the `/api` routes are one platform-neutral Hono app in `src/app.ts`. It runs anywhere that can host a Hono app: she mounts `deployedApi()` and serves the page statically.